# On-call runbook: triaging a prompt-cache write alert for Claude API agents

The alert fires when `cache_creation_input_tokens`, the tokens a request wrote to the prompt cache, rises sharply in a thinking-enabled agent loop. Ask these questions in order.

**1. Did the conversation move to another model?** Caches are scoped to a model, and no request form carries one across a switch. The rebuild is expected.

**2. Did the API drop a thinking block?** This is the other event with no cache-preserving alternative. A block is safe when the receiving model can read it and it is passed back unchanged. Check where the history came from: blocks written by Claude Mythos 5.2 or Claude Fable 5.2 cannot be read by any model released earlier, which therefore receives the request without them.

**3. Did a plain user message arrive after tool use?** Look at the model version.

| Model | Previous-turn thinking blocks on a non-tool-result user message |
|---|---|
| Opus 4.5 and later, including Claude Opus 5.6 | Preserved by default; messages cache valid |
| Sonnet 4.6 and later | Preserved by default; messages cache valid |
| Claude Haiku 5.5 | Preserved by default; messages cache valid |
| Earlier Opus and Sonnet, Haiku through 4.5 | Stripped; messages after the first stripped block leave the cache |

A spike on that kind of turn for a model in the last row matches stripping.

**4. Did the code edit something at the top level?** Tool additions or removals, system prompt edits, injected-then-deleted reminders and `effort` changes all break the cache, but each has a cache-preserving form on supporting models. File these as fixable bugs, after confirming that the route's model supports the relevant form.